**My real MCP server is already a container that another project starts. Must I move it into the tunnel's compose file before Claude can reach it?**

No. With the MCP tunnels quickstart stack on Claude Platform (research preview), you have two options: add your server as a service in `docker-compose.yaml`, or run it on the same Docker network as the stack. Either way, the tunnel's proxy needs a route to it. Add an entry under `routes` in `config/mcp-proxy.yaml`, shaped like the sample's. Here `orders`, `orders-mcp` and its port are example values:

```yaml
routes:
  echo: http://hello-mcp:9000
  orders: http://orders-mcp:9000
```

Finish by restarting the proxy with `docker compose restart mcp-proxy`.